No beta header is listed as required when a developer narrows Claude's web access on a per-request basis. The filter travels with the tool: the request includes `web_search` or `web_fetch`, and that tool has an `allowed_domains` or `blocked_domains` field naming the hosts. This is how web domain restrictions work in Claude's Messages API, where their status is Available. Managed Agents differs, placing the fields on an agent toolset and remaining in Beta.